**Q: Worker agent for a Claude Managed Agents roster, Python. Model, prompt, tools: what's the recommended shape?**

Choose a smaller current-generation model. Claude Haiku 5.5 is the default pick, and Claude Sonnet 5.6 fits when the delegated work needs more judgment. Keep the `system` prompt narrow and enable only the tools the job requires. The roster is the coordinator's list of agents it may delegate to, in this beta API. A read-only researcher looks like this:

```python
worker = client.beta.agents.create(
    name="Web researcher",
    model="claude-haiku-5-5",
    system="Answer exactly the question you are given. Report concise findings with a source URL or file path for every claim.",
    tools=[{
        "type": "agent_toolset_20260401",
        "default_config": {"enabled": False, "permission_policy": {"type": "auto"}},
        "configs": [{"name": n, "enabled": True} for n in ("read", "glob", "grep", "web_fetch", "web_search")],
    }],
)
```